**What to do when auto mode keeps blocking actions**

Block after block in a Claude Code auto mode session usually points to a gap in what the classifier knows: the model that reviews Claude's actions lacks context about your infrastructure. An administrator can supply that context by configuring trusted infrastructure, which means listing trusted repos, buckets, and services in `autoMode.environment`. If the classifier stopped something it shouldn't have, you can also report the false positive with the `/feedback` command.